An administrator at an e-commerce company turned on `allowManagedPermissionRulesOnly` in Claude Code, expecting unlisted plugins to lose their tool pre-approvals. A developer then showed her a home-made plugin, loaded from a folder with `--plugin-dir`, whose skills still used their pre-approved tools without a prompt.

This is the session-only exemption. In Claude Code v2.1.284 or later, session-only plugins, such as one loaded with `--plugin-dir`, are exempt from `allowManagedPermissionRulesOnly` for their `allowed-tools` field, where skills and commands pre-approve tools. The Claude Desktop and `anthropic-skills` cases are excluded from that exemption.

She can block the flag itself by turning on `disableSideloadFlags` in managed settings:

```json
{
  "disableSideloadFlags": true
}
```

After that, `claude --plugin-dir ./x` exits with a message naming `disableSideloadFlags`.